Zero collected tool results can occur even after a manual Go loop has confirmed that Claude's response stopped for tool use. It is rare, and it happens when a Messages API response reports `tool_use` without including any tool call. Continuing would pass an empty slice to `anthropic.NewUserMessage(toolResults...)` and send a blank user turn. With the Claude Go SDK, the fix is to `break` first, on the test `len(toolResults) == 0`.